Explaining in words where one field sits on a crowded page is slow. Showing it is much quicker: capture a screenshot of that region of the screen, or upload an image, and Claude is directed to the precise button, field, or detail. Claude in Chrome, Anthropic's extension for Google Chrome on Pro, Max, Ultra, Team, and Enterprise plans, offers this as visual context sharing.